**Q: We want our own interface wrapped around a normal Zoom meeting. A custom UI means the Zoom Video SDK, doesn't it?**

Not according to the partner-built Zoom plugin for Claude in Anthropic's knowledge-work-plugins repository. Its `zoom-meeting-sdk-web-component-view` skill describes itself as the correct web skill for a custom UI around a real Zoom meeting. That skill covers Zoom Meeting SDK Web Component View, which embeds meeting components in a web application and offers a customizable UI. The skill tells Claude not to route to the Video SDK unless the user is building a non-meeting custom session product. Because your product wraps an actual Zoom meeting, the skill's guidance points to Component View.